**Opening the Claude Code extension's settings in VS Code**

The keyboard shortcut `Cmd+,` on Mac, or `Ctrl+,` on Windows and Linux, is the first step to reaching the settings of the Claude Code VS Code extension. Press it inside VS Code, then search for "Claude Code" to bring up the extension's options. Each of those options has a full name that starts with `claudeCode.`, such as `claudeCode.useTerminal`, and searching for the full name finds that particular setting.